**Q: We've got Sonos speakers scattered all over the house. If I'm cooking and then move to the living room, could Claude bring the music along, or get both rooms playing the same thing?**

Both are covered by the Sonos plugin for Claude. Its marketplace listing says it can move the music from one room to another, and that it can group and ungroup rooms for synchronized multi-room listening. Grouping the kitchen with the living room fits your second case, and moving the audio fits your first.

Three listed tools match these jobs by name: `add_players_to_group` and `remove_players_from_group` for grouping and ungrouping, and `move_audio_to_players` for moving the music between rooms.